**I'm writing a nightly sync that copies all of our Claude Platform workspaces into an internal inventory. Any gotcha with the listing call?**

Watch out for the default workspace, the one every organization has. List Workspaces skips it unless your request passes this parameter:

```
include_default=true
```

Without it, your inventory will be missing that workspace. Once included, it needs no special ID handling in your schema. Its identifier starts with `wrkspc_` like every other workspace ID, in the style of `wrkspc_01JwQvzr7rXLA5AGx3HKfFUJ`. Get Workspace accepts that ID too, so after storing it you can fetch the default workspace directly, the same way you would fetch one you created.